**Before I try Learn with Coursera in Claude, I'm curious what it's going to ask me. Is it a long intake form, or something I can get through quickly?**

It asks three quick questions. Learn with Coursera, a plugin in the Claude plugin marketplace, opens with a diagnosis step that covers the following. First comes your topic and how it applies to your role. Next is your familiarity level, on a range that runs from "brand new" to "solid, want more". Last is your preferred learning format. With your needs diagnosed, the plugin moves on to searching Coursera's catalog for matching content, which requires the Coursera connector to be enabled.